**Why devices are updated before SSH and WSL retention is turned on**

Other settings can switch off when an older Claude Desktop on third-party (3P) build receives a retention key that it doesn't know, and a Linux device in that state may not run automatic deletion of idle sessions at all. The rollout order that avoids this is to bring every device to Claude Desktop 18.19841.0 or a newer version first and change the configuration second. The key concerned is `codeSessionRetentionIncludeSshAndWsl`, which brings Code sessions on SSH hosts and in WSL under the `codeSessionRetentionDays` idle period.